**FAQ for new team members: connectors in Claude Code**

A connector is an MCP (Model Context Protocol) server added in claude.ai. Claude Code loads connectors when it is signed in with a claude.ai subscription login, and the `/mcp` command displays them.

*Who adds connectors, and where?*
They are added at claude.ai/customize/connectors, and any authentication they need is completed in claude.ai as well. For organizations on Team and Enterprise plans, an Owner can add servers for the organization.

*My organization provides many connectors. Why is my list short?*
Look at the end of the claude.ai section for a row named `Show unused connectors`. Anything you have never signed in to sits behind it, and selecting the row expands the group. Connectors you signed in to in the past are not collapsed, including those that currently need you to authenticate again.

*Nobody added `claude.ai Claude Docs`. Why is it there?*
Anthropic provides certain connectors without action from you or an Owner. This one is listed with no setup on accounts where Claude Docs is available. Claude uses it when you request a document intended for other people. You can switch off that connector alone.

*My network dropped as the session started and no connectors loaded. Must I restart?*
Not at first. After a temporary network problem, Claude Code repeats the fetch in the background, making up to three retries, and a successful one brings the connectors in. Restart Claude Code to fetch the list afresh if they still haven't appeared.